An automated upgrade bot opens a pull request on an open-source Python chess commentary tool and flags that the `anthropic` package, at 2.0.0, has a different license. The maintainer also uses the `ant` CLI in scripts and wants to know whether anything needs editing.

The flag is accurate. Beginning with the first versions that use Claude API version `2026-10-21`, the Claude API SDKs and the `ant` CLI are licensed under the Apache License, Version 2.0. For this project those versions are `anthropic` 2.0.0 and `ant` 2.0.0. Earlier releases remain under the MIT License, so a branch pinned to an older version keeps MIT.

The license change calls for no code changes. If the project keeps a record of its dependencies' licenses, such as a credits section in its README, the maintainer should update the two entries to Apache 2.0.